**Aptus.AI - NextOS tools: how many, and what are they called?**

The Aptus.AI - NextOS plugin in the Claude marketplace provides three tools: `find_legal_sources`, `get_court_ruling` and `get_legal_source_provisions`. Through the plugin, an assistant can carry out NextOS's legal research, which means finding the legislation and case law that bear on a question you describe, what a court ruling holds from its citation, or what a named law, regulation or supervisory document provides on your point. You make requests in natural language. The plugin is read-only and requires an Aptus.AI account with an active subscription.